Record a skill, a Cowork feature in Claude Desktop, changed in v6.28899.2 (2026-11-19) to stop recording in three situations: the screen locks, the computer sleeps or, on Mac, the user switches users. The stopped recording then waits for the user to choose Done or Discard. It doesn't wait indefinitely, because it is discarded after an hour.